Suppose a Slack thread has run long, and a key decision was made near the top. Tagging `@Claude` at the bottom doesn't guarantee that Claude sees that decision, because a mention partway into an existing thread hands over only a window of messages, with other bots' replies left out. The fix is to repeat the decision, or any other critical detail, in the request itself. This behavior is part of conversation context in Claude Tag, under which each session reads the thread it belongs to and the channel around that thread.